**Briefing: Tropic in the Claude Marketplace**

Tropic appears among the plugins in the Claude marketplace on claude.com. Its listing carries the tagline "Save money on Software + AI contracts", and a user connects it to Claude by choosing the listing's "Add to Claude" option.

*The argument Tropic makes.* According to the listing, the prices of software and AI are not public. A buyer who searches the internet therefore cannot learn from the results whether they are overpaying. Tropic says that it can answer that question where a web search cannot.

*What Tropic offers as evidence.* The listing says that, once Tropic is connected to Claude, a user can benchmark their software and AI pricing against $18B+ in verified technology transactions. To benchmark a price is to compare it with a body of reference data, which here is that pool of more than $18 billion in transactions. Both the figure and the word "verified" are the listing's own claims.

*The tools named for benchmarking.* A tool, in this setting, is a named function that the listing makes available to Claude. Four of Tropic's tools have names that refer to price benchmarking:

- `run_price_benchmark`
- `list_price_benchmarks`
- `get_price_benchmark`
- `create_manual_benchmark_request`

Each name starts with a different verb (run, list, get, create), and only `list_price_benchmarks` uses the plural form.